Claude Fable 5.2 is priced at $8 USD per million input tokens and $40 USD per million output tokens. Claude Opus 5.5 costs $4 USD and $20 USD for the same amounts, so migrating from Claude Opus 5.5 doubles both rates. Prompt cache reads stay the same between these two models, at $0.20 USD per million tokens on each.